**Questions and answers about TaxAct for Claude**

*What is TaxAct in the context of Claude?*
It is a plugin that can be added to Claude. Its listing appears in the Claude marketplace at the address claude.com/marketplace/plugins/taxact, where the link for adding it is labeled "Add to Claude".

*What does the listing say a user can do with it?*
Three things are named in the TaxAct description. A user can compare the costs of filing, get an estimate of their tax refund, and check what documents they need.

*How many tools does the plugin provide?*
TaxAct provides eight tools, each a named function that comes with the plugin.

*Which tool names concern costs and estimates?*
Two do: `compare_filing_costs` and `estimate_taxes`. Their names line up with the filing-cost comparison and the refund estimate that the listing describes.

*Which tool names concern documents?*
The word "document" appears in two names, `tax_document_checklist` and `explain_tax_document`. The first matches the listing's statement about checking which documents are needed, and the second refers to explaining a tax document.

*Which tool names concern questions and experts?*
These are `ask_tax_question` and `connect_with_expert`.

*What are the remaining two tools?*
The set of eight is completed by `tax_deadlines` and `find_interview_topic`.

*Does the one-sentence description cover every tool?*
It does not. The TaxAct description mentions only filing costs, refunds and required documents, while the tool names also refer to deadlines, experts, interview topics, tax questions and document explanations.